**Delisting a connector from the Claude directory**

A developer who wants a published connector taken out of the Claude directory uses email rather than the developer portal. The portal route, through the **Delist plugin** command, applies to plugin listings. For a connector, the owner of the listing sends the removal request in a message addressed to `mcp-review@anthropic.com`.